An architecture firm's Python assistant lost a long building-energy simulation when the API was overloaded for a few seconds. The failed request ended the loop, and the loop's cleanup stopped the simulation.

The assistant uses async tools on the Claude Messages API, so a simulation call stays in the `running` state across several requests while the work continues on the firm's machines. A request that fails for good during that time costs more than usual. Anthropic's example Python loop therefore has the client retry a failed request up to 10 times, where the SDK's default is 2, so that a short overload doesn't end the loop while a call is running.

Those 10 retries usually take under a minute, or longer if the API says how long to wait. If the last one also fails, or the SDK doesn't retry the error, the loop still ends.